**A second place to read about trust and safety for Claude Code**

Trust and safety information for Claude Code users is offered in more than one location. A reader who already knows the Anthropic Trust Center has another site available on the same subject, reached through the `/transparency` path of `www.anthropic.com`. The full URL is `https://www.anthropic.com/transparency`, and the page found there is called the Transparency Hub.